Monthly updates to the decision tree and quarterly reviews of the risk assessment keep a research plan current once a project is under way. Alongside those two rhythms, the researcher records each adversity and how it was handled. Execution begins with living documents, meaning planning files that continue to be revised during the project. All four practices make up the first-quarter advice of the Skill 9 Meta-Framework, a reference file in the scientific-problem-selection skill of Anthropic's bio-research plugin.